A QA analyst is writing automated checks for a hospital's new patient lookup service, which is a FHIR API. He needs to know which top-level fields a correct search reply should contain.

The pagination reference of the fhir-developer skill, part of Anthropic's Claude for Healthcare plugin, lays out the shape. A search response is a resource with `"resourceType": "Bundle"` and `"type": "searchset"`. It carries a `total` count, a `link` array whose objects each have a `relation` and a `url`, and an `entry` array holding the results. His checks can test for each of these, using the reference's example:

```json
{
  "resourceType": "Bundle",
  "type": "searchset",
  "total": 150,
  "link": [
    {
      "relation": "self",
      "url": "https://fhir.example.org/Patient?name=Smith&_count=10"
    },
    {
      "relation": "next",
      "url": "https://fhir.example.org/Patient?name=Smith&_count=10&_offset=10"
    }
  ],
  "entry": [
    {
      "fullUrl": "https://fhir.example.org/Patient/123",
      "resource": { "resourceType": "Patient", "id": "123" },
      "search": { "mode": "match" }
    }
  ]
}
```